**Resume the interrupted work, or check for an added CA**

Suppose an install of a Claude Enterprise MCP tunnel stopped at setup, and running setup again succeeded. The remaining job is to complete that install, and the same goes for any other procedure that setup cut short. When there was nothing in progress, a different check applies: decide whether the tunnel needs the procedure called "Switch to a CA that setup added," where CA means certificate authority.